A website or research database that Claude can't reach just after the Claude Science plugins were added calls for a short pause. Suppose a researcher finishes setup, brings Claude a question right away, and finds that Claude can't get to a database yet. The recommended step for Claude Science is to let a few minutes pass and then begin a new chat.